The technology coordinator at a rural school plans to copy a math check onto classroom laptops and asks whether stylesheets or font files have to travel with it.

Under the `k12-check-for-understanding` skill in Anthropic's anthropics/k12-teacher-skills repository, they do not. Both HTML files, student and teacher, must render standalone, with styles inline in a `<style>` block and no external CSS, fonts or scripts.

The two files share a base CSS block that begins with a Georgia serif font:

```css
body{font-family:Georgia,serif;margin:40px auto;padding:0 24px;color:#1a1a1a}
```

The student file adds its own rules, including `body{max-width:700px}`, a name line, response lines and print styles. The teacher file adds different ones, starting with `body{max-width:800px;background:#fafaf8}` and covering the meta grid, tables and colored callouts.